**The ActiveCampaign connector for Claude**

A connector is an integration that a user adds to Claude so that Claude can work with an outside service. The Claude marketplace lists one for ActiveCampaign at claude.com/marketplace/plugins/activecampaign-connector, where an "Add to Claude" link appears beneath a one-line summary: "Create and send campaigns, build automations, automate reporting, and analyze performance."

The listing describes ActiveCampaign itself as "the AI marketing platform for growing businesses." It then sets out the work that the connector supports. On the marketing side, users can create email campaigns, edit them, and send them, and they can build automations. On the sales side, they can manage their pipeline. A third area is customer data, where the listing names two jobs in particular, organizing contacts and adding tags.

The scale of the connector is given as "390+ tools." The listing says these tools cover five subject areas:

1. campaigns
2. automations
3. contacts
4. deals
5. reporting

It also names four analytical tasks that the tools make possible: running campaign reports, auditing automations, checking audience health, and reviewing the pipeline. All four are described as "grounded in your account data," meaning the user's own ActiveCampaign account supplies the information. The tool count and these capabilities are the listing's own claims about the connector.